Moving a TypeScript application to a newer Claude API version is done by upgrading to a new major version of the Anthropic TypeScript SDK. The link exists because each request to the Claude API runs under an API version, and the SDK sends its requests under the one that was current when its major version came out. As a concrete case, releases of `@anthropic-ai/sdk` before 1.0.0 do not use it, and 1.0.0 is the earliest to use the API version named `2026-10-21`.